To save money, a crop-rotation planner on the Claude API hands the conversation to a different Claude model whenever a question looks easy. Each handoff is followed by a cache miss, because prompt caches are per-model: switching mid-conversation loses what was cached.

When a model switch or a top-level `effort` change is wanted anyway, schedule it where the cache was going to break regardless. One such point is between conversations. The other comes with compaction, when the conversation history is condensed: make the change on the first request after the compaction, not on the request that triggers it.

A model change also calls for re-checking short prompts. The minimum cacheable prefix length is per-model, so the planner's brief instructions may stop caching on the new model, or may begin caching there when they did not before.